**Can SSH forwarding stay off on a host used by Claude Desktop?**

An administrator can leave TCP, Unix socket, agent, and X11 forwarding disallowed on the SSH server of a machine that hosts Claude Desktop SSH remote sessions, since none of the four is needed there. One case is different. When the connection passes through a jump host, that machine has to permit TCP forwarding to the session host's SSH port. This condition applies to the `ProxyJump` host.